Accuracy, reliability and audit trails are the qualities that institutional-grade financial analysis needs and that web search is said to lack, since its results may be out of date or wrong. Verified data with proper citations is what MCP data sources are credited with supplying. On this reasoning, Anthropic's comps-analysis skill in anthropics/financial-services bars Claude from treating web search as a primary data source when it builds a comparable company analysis.